Sora 2 creates its voice character fresh on every call, so a follow-up segment to an existing Sora 2 clip, such as a 12-second ad, cannot lock the voice. The QuickDesign skill in anthropics/claude-plugins-community gives three options for `sora2-i2v` users in that position: (a) make the follow-up standalone with no continuity expectation, (b) generate it as a single longer Sora call, or (c) switch to Seedance R2V, the reference-to-video model.